Working with Claude Code from a device where nothing has been set up locally is possible if you have a Claude subscription. Cloning a GitHub repository additionally takes a connected GitHub account. In this arrangement there is no Docker to install and no setup effort, and by default the shell commands and file edits are isolated in a VM that Anthropic hosts. The feature to start with is a cloud session.